A Claude API project with no eval that can be run is not ready for a search over prompt wordings, since nothing would show whether a faster wording kept quality intact. A latency profile, a list of options and proposed diffs are all still possible without one, though no change can be called a win. To unlock the wording search, `/claude-api hillclimb`, the developer first builds an eval, and the `/claude-api` skill's subcommand for that job is `/claude-api build-eval`.